The scvi-tools environment reference in Anthropic's Bio-Research plugin includes two installs for particular kinds of analysis. One adds spatial analysis support by installing squidpy next to scvi-tools and scanpy, in a Python 3.10 Conda environment named `scvi-spatial`. The other adds MuData support for multiome data through the mudata and muon packages.

```bash
# Spatial analysis support
conda create -n scvi-spatial python=3.10
conda activate scvi-spatial
pip install scvi-tools scanpy squidpy

# MuData support (multiome)
pip install scvi-tools mudata muon
```